**Pull request filters on a scheduled task's GitHub trigger**

Pull request filters limit which PRs start a new session for a Claude Code cloud scheduled task (formerly a routine, in research preview). Every condition has to match for the task to trigger. Eight fields are available: Author, the PR author's GitHub username; Title, the title text; Body, the description text; Base branch, the branch the PR targets; Head branch, the branch the PR comes from; Labels, the labels applied; Is draft, whether the PR is in draft state; and Is merged, whether it has been merged.